The IT administrator of a school district is setting up Zoom access so that staff can have Claude turn meeting notes into documents in Zoom. She is at the step of choosing permissions and needs to know which one document creation depends on.

In the Zoom plugin, a partner-built plugin in Anthropic's knowledge-work-plugins repository, the "Create a Zoom Doc" example lists a single required scope:

```text
docs:write:import
```

A scope is a named permission attached to the access an app is given. This one is listed for creating a Zoom Doc through the `zoom-docs-mcp` server, where the creation tool is `create_file_with_content`. The administrator therefore includes `docs:write:import` in the setup. If she wants help with the wider configuration, the plugin's `/setup-zoom-oauth` workflow is for choosing the auth model, scopes and redirect flow of a Zoom app.